Getting around the npm dependency chain, which had raised security concerns and initially blocked deployment, was the problem Stripe had to solve before giving its engineers Anthropic's coding assistant. Scott MacVicar, Stripe's developer infrastructure lead, worked directly with Anthropic through two to three months of testing and iteration. Anthropic's customer case study says the outcome could be rolled out safely company-wide: a signed enterprise binary version of Claude Code.